**One omission, different status codes on two Linked billing calls**

An HTTP client that drops a header can make the status check (`GET /v1/user_profiles/{id}`) fail with `400` and the unlink endpoint (`POST /v1/user_profiles/{id}/unlink`) fail with `404`. In the Claude Platform OAuth Linked billing beta, these can share a single cause. Error handling shouldn't conclude from the unlink's `404` alone that the customer's user profile is gone, although a nonexistent profile does produce `404` on both calls. The thing to verify first is the beta header, which for the unlink endpoint is `user-profiles-search-2026-08-30`.